**Q: So with /math-proof:solo there's no searching the web or running scripts, and it won't pause to ask me things. Have I understood that?**

You have. The math-proof plugin's solo skill for Claude Code defines the work as a pure reasoning task, with no web access and no code execution. The shell is reserved for three commands only: `mkdir`, `cp` and `cmp`, which handle creating the run directory, copying a problem file and comparing it. On questions, the skill tells Claude to work unattended and never stop to ask, on the stated grounds that there is no one to answer.